**Walk me through it: what are the steps for a pushed authorization request when signing in with Claude?**

A pushed authorization request (PAR) takes two steps in signing in with Claude, which is in beta:

1. Send the authorization parameters, such as `scope` and `nonce`, in the body of a request to `https://auth.claude.com/v1/oauth/par`. The endpoint returns a `request_uri`.
2. Put that `request_uri` in the authorization URL, `https://auth.claude.com/oauth/authorize`.

The discovery document sets `request_uri_parameter_supported` to `false`, and that doesn't block this flow. The flag says only that `auth.claude.com` won't fetch an authorization request from a URL that you host. A `request_uri` returned by the PAR endpoint works.